**The session-wide skill cap**

Claude Managed Agents (beta) sets its skill cap at the session level: a maximum of 500 skills. Skills are reusable, filesystem-based resources that give an agent domain expertise. The count is not kept per agent. All of a session's agents fall under the same total, and skills are counted once across them, so a session with one agent and a session with several face an identical ceiling of 500.